# Recipe: trace when a component entered a Claude Enterprise plugin

**Goal.** Find which upload added the `call-prep` command to the `sales-toolkit` plugin, and who sent it, using the Plugins API.

**Why the history can answer this.** Each upload leaves a plugin version, an immutable snapshot of the files it delivered. Later uploads do not alter it. You can recognize one by `"type": "plugin_version"`, a `pluginver_` ID, and the `plugin_id` of the plugin it belongs to.

**Step 1: list the versions.** Call `GET /v1/organizations/plugins/{plugin_id}/versions` with an Enterprise Admin API key that has `read:plugins`. In the Python SDK:

```python
client = anthropic.Anthropic()

versions = client.organization.plugins.versions.list(
    "plugin_01Hq3vX8kZcN2mB7pR4tY9wL", limit=50
)

for version in versions:
    print(f"{version.id}: {version.manifest_version}")
```

The loop pulls further pages without extra code, and `limit` accepts 1 to 1,000. Ordering is by `created_at`, newest first, so the opening item corresponds to the plugin's `latest_version_id` and the loop moves backward in time.

**Step 2: inspect `components` on each version.** The array names what that version contains, giving a `type` (such as `skill`, `mcp_server` or `command`), a `name`, and a `description` that can be `null`. Look for the oldest version with this entry:

```json
{
  "type": "command",
  "name": "call-prep",
  "description": "Builds a one-page brief for an upcoming call."
}
```

Read the field from the version, not from the plugin. The plugin's `components`, `display_name`, `description`, `manifest_version`, `content_scan` and `reach` reflect the served version, while each version object reports them for itself.

**Step 3: read the provenance.** `created_by` identifies the uploader, as in `{"type": "api_actor", "api_key_id": "apikey_..."}`. `release_notes` holds the text sent with the upload, which claude.ai also displays in its version history.